**I'm building a CRM calling integration with the Zoom plugin from anthropics/knowledge-work-plugins. Since it's mostly API calls, I assume `zoom-rest-api` is the main skill to lean on?**

No, `phone` is the primary skill. The partner-built Zoom plugin's "Zoom Phone Smart Embed CRM Integration" use case lists four skills as needed, and it marks only `phone` as primary:

- `phone` (primary)
- `zoom-oauth`
- `zoom-rest-api`
- `zoom-webhooks`

So `zoom-rest-api` is on the list, next to `zoom-oauth` and `zoom-webhooks`, but it doesn't lead. The guide's suggested next reading also sits under the `phone` skill: `../../phone/SKILL.md`, `../../phone/RUNBOOK.md`, and `../../phone/references/deprecations-and-migrations.md`, with paths relative to the use-case file.